`rbac_group_id` is a response field of List User Activity (`GET /v1/organizations/analytics/users`), the Claude API endpoint that Claude Enterprise organizations call with a `read:analytics` key. It holds the tagged identifier of an RBAC (role-based access control) group, in the form `rbac_group_...`, spelled exactly as the spend-limits API spells it. The field is present only when the request grouped by that dimension, using `group_by[]=rbac_group_id`; ungrouped per-member rows do not include it.